Production requests should wait until three things have happened on a newly configured Claude Platform workspace: test requests free of sensitive data were sent, a first new object landed under `slab/` or `safeguards-data/slab/` in the **Sealed Safety Data storage** bucket, and 10 more minutes passed. A bucket that a different workspace already writes to gives no such confirmation, and then the Anthropic account team should be asked first. This routine is **Check your setup**, the final part of setting up the Enterprise Frontier Safeguards beta.